Getting the Claude API to attempt a failed thread summary a second time takes no changes to the request. Success is not guaranteed: the new summary call might come back empty, and requests that include `tools` are one example. A refusal makes repetition the weaker choice, because the identical input might be refused again. Drop `thread` and send everything, or supply a summary yourself if no async tool call is in progress. When you do repeat a continue request under threshold compaction (beta, `compact_20260112` edit), reuse its `previous_message_id` unchanged.